When is it safe to hand control back to a deployment tool after upgrading self-hosted Claude Managed Agents on Kubernetes? Two conditions must hold: everything is running again, and the tool's source agrees with the deployment. Until then, a tool such as Argo CD could revert edits or bring stopped components back. That risk covers the whole shutdown, which runs from finishing sessions, to stopping outside workers' sessions, to stopping each environment's dispatcher and sandbox pods, to stopping servers last. Disable automated sync before any of it begins.